`strictKnownMarketplaces` is a list in Claude Code managed settings that must sometimes include a marketplace already declared in `extraKnownMarketplaces`. For Claude Desktop on 3P, this applies in two cases: Claude Desktop's `userPluginMarketplacesEnabled` is `false`, or the managed settings already have a `strictKnownMarketplaces` list. Add the same `source` object to the list, for example:

```json
{ "source": "git", "url": "https://git.acme.example.com/claude-plugins.git" }
```

Otherwise Claude Code refuses the marketplace. The list in the managed settings file replaces the one that Claude Desktop supplies.